Every handoff that reaches Ingrid, an on-call engineer at a video hosting company, looks different, and she wastes time searching for the basics. She asks the support lead whether there is a fixed layout they could all use.

The customer-escalation skill in Anthropic's customer-support plugin includes a template for its escalation brief. The header looks like this:

```
## ESCALATION: [One-line summary]

**Severity:** [Critical / High / Medium]
**Target team:** [Engineering / Product / Security / Leadership]
**Reported by:** [Your name/team]
**Date:** [Today's date]
```

Seven sections follow in order: Impact, Issue Description, What's Been Tried, Reproduction Steps, Customer Communication, What's Needed, and Supporting Context. The Issue Description is kept to 3-5 sentences. Severity has three levels, so Ingrid would see Critical, High or Medium on each brief directly under the summary.